**`Todo.md` and `todo.md` in one memory store: trouble on a Mac mini?**

*I'm about to run a self-hosted Claude Managed Agents worker on macOS with a default volume, and our store has a few names like these.*

Expect a collision. The worker downloads each memory store onto the host's filesystem, and macOS volumes ignore letter case by default. Two memory paths whose only difference is capitalization, like your pair, therefore collide on that machine. Anthropic's recommendation for memory stores in self-hosted sandboxes, which are in beta, is a case-sensitive filesystem, precisely so that such paths stay distinct. Case sensitivity is a recommendation, whereas a POSIX filesystem is a firm requirement. With names like yours already in the store, follow the recommendation.